**One AWS account for every tenant: can Bedrock ZDR apply to just some?**

*Mistaken belief:* On Amazon Bedrock, I figured zero data retention (ZDR) follows each end customer Anthropic approves, and that I could unlink an account later if the layout turns out wrong.

*Answer:* Neither is safe to assume. ZDR on Amazon Bedrock can cover the whole AWS account, so ask your account team how to send approved end customers' traffic. End-customer ZDR there also requires linked AWS accounts, and you can't unlink them yourself, so settle which accounts to link beforehand. Contact the account team before accepting the Platform Zero Data Retention terms. User profiles and enrollment links still come from an organization on the Claude API.